`MessageNewParams.CacheControl` is the request-level prompt caching field in the Claude Go SDK. It differs from the `CacheControl` field on a single block such as a system text block: set at the top level, the cache marker is auto-placed on the last cacheable block of the Claude API request, so no block has to be selected in code.

```go
params := anthropic.MessageNewParams{
    Model:        "claude-opus-5-6",
    MaxTokens:    16000,
    CacheControl: anthropic.NewCacheControlEphemeralParam(),
    Messages: []anthropic.MessageParam{
        anthropic.NewUserMessage(anthropic.NewTextBlock(longText)),
    },
}
```